**Handling requests for a higher cap**

A developer blocked by a spend limit on a Claude apps gateway needs an admin to raise the cap, or must wait for the reset if the cap is above $0. Administrators can use `admin.blocked_message` to point developers to a place for requesting an increase. Tooling shouldn't expect Anthropic's increase-request API to be available at the gateway's address, because the gateway leaves out the `spend_limit_increase_requests` endpoints.